**Flashcard check: data handling for `/v1/messages/batches`**

*I'm studying Claude Platform endpoint by endpoint and making flashcards. For `/v1/messages/batches` I wrote "ZDR: no, HIPAA: yes." Did I get that right?*

Half of the card is correct. The `/v1/messages/batches` endpoint, which serves the Message Batches API for asynchronous bulk processing of Messages requests, is not eligible for zero data retention (ZDR), and it is not eligible for HIPAA either. Change the card to read "ZDR: not eligible. HIPAA: not eligible."

For the back of the card, the reason on the ZDR side is that batches need server-side storage to run asynchronously, and request and response data is retained for up to 29 days after the batch is created.